# How to connect the Claude Security GitHub Action with workload identity federation

The Claude Security Plugin's GitHub Action scans code for vulnerabilities. Workload identity federation signs it in with no secret kept in the repository. An organization admin sets it up in the Claude Console.

1. Print the repository's OIDC subject (`<subject>`), then `<owner-id>` and `<repo-id>`, with the two commands below.
2. Pick a workspace. The plugin's CI guide recommends a standalone one for this job alone, with a monthly spend limit, rather than the Default Workspace. Open **Settings** → **Workload identity** → **Connect workload**.
3. For the issuer, choose **New provider** → **GitHub Actions**, or **Registered issuer** if that tile reads **Registered**.
4. Make one rule per repository. Enter the owner, `<owner-id>` and the repository name alone; a blank repository matches every repository of the owner. Leave **Branch / ref** empty. Set **Allowed events** to **Any event**, since the default, **Only push**, refuses pull requests.
5. Under **Advanced match options**, set **Subject pattern** to `<subject>:*`, replacing the Console's ID-less form if yours differs. Enable the rule in that workspace only. Leave the token lifetime at 10 minutes and the scope as it is.
6. As the target, choose **New account** and name the service account.
7. Save the organization, rule, service account and workspace IDs as repository variables.

```bash
gh api repos/OWNER/REPO/actions/oidc/customization/sub --jq .sub_claim_prefix
gh api repos/OWNER/REPO --jq '.owner.id, .id'
```

In the workflow, add `id-token: write` to `permissions` and pass the four variables. Do not pass `anthropic_api_key` as well, because a key takes precedence over federation.

```yaml
      - id: claude-security
        uses: anthropics/claude-plugins-official/plugins/claude-security
        with:
          anthropic_organization_id: ${{ vars.ANTHROPIC_ORGANIZATION_ID }}
          anthropic_federation_rule_id: ${{ vars.ANTHROPIC_FEDERATION_RULE_ID }}
          anthropic_service_account_id: ${{ vars.ANTHROPIC_SERVICE_ACCOUNT_ID }}
          anthropic_workspace_id: ${{ vars.ANTHROPIC_WORKSPACE_ID }}
```